**Data freshness in the earnings-analysis skill**

The earnings-analysis skill in Anthropic's anthropics/financial-services repository has a timeliness checklist that tells Claude to verify that all data in an earnings update comes from the latest quarter. Claude is to do this by actively searching for recent earnings, not by relying on its knowledge cutoff. The same checklist requires that the report include no outdated information and that the earnings release date fall within the last 1-3 months, rather than being 6+ months old.